**Different hostnames in `sub` and `iss` are fine**

A JWT-SVID (SPIFFE's signed JWT identity) sent to Anthropic for Claude API access can have a `sub` of `spiffe://prod.example.com/ns/inference/sa/worker` and an `iss` of `https://oidc-discovery.prod.example.com`. The hostnames differ, and Workload Identity Federation allows that. One value sets the scope in which the workload's identity is named, and that is the trust domain. The other tells Anthropic, in `discovery` mode, where to retrieve signing keys, and that is the issuer URL.